Twenty minutes after an engineer disabled the company's encryption key by mistake, a ferry operator's timetable assistant is still answering questions. The on-call developer wonders whether the change did anything.

It did, with a delay. On Claude Platform, once a customer-managed key (a key held in the customer's own key management service) has taken effect, requests to the workspace start failing up to an hour after it is revoked or disabled. Within about an hour of disabling, Anthropic can no longer decrypt the data that the key protects.

There are limits: a small set of records stays outside the key, and revoking or disabling neither deletes data nor undoes reads that already happened. The developer should re-enable the key, or restore Anthropic's access to it. Requests that failed meanwhile aren't retried, and deleting the key can't be undone.